**Q: What options can I set on a text field when my MCP server asks the user for input?**

A text field in Model Context Protocol elicitation (a tool requesting information on demand) is described by `StringSchema`. As specified in SEP-1034, created on 2025-07-22, its TypeScript definition is:

```typescript
export interface StringSchema {
  type: "string";
  title?: string;
  description?: string;
  minLength?: number;
  maxLength?: number;
  format?: "email" | "uri" | "date" | "date-time";
  default?: string; // NEW
}
```

Only `type: "string"` is required. The `format` option takes one of four values: "email", "uri", "date" or "date-time". The piece that SEP-1034 introduced is `default`, an optional string. That SEP is a historical record, so the current MCP specification governs if the two differ.